An intercepting proxy or captive portal can reply to a runner's work poll with its own page in place of the queue's expected JSON. In a Claude Code self-hosted environment (public beta; Team and Enterprise plans), a runner is the process in your network that picks up cloud sessions. For a runner behind a proxy, the remedy is to have the proxy leave responses from `api.anthropic.com` unaltered. You can recognize a non-JSON or otherwise unexpected poll body in the log by `Poll failed` lines containing `rejecting the malformed poll response`.